**Our deploy job touches one Claude workspace today, maybe a second one someday. Should its federation rule cover all workspaces now?**

Keep it to the one workspace. A Workload Identity Federation rule on the Claude API can set its reach with `workspace_id` or with `applies_to_all_workspaces`, and `workspace_id` is the preferred choice. The exception is a rule that must apply to every workspace in the organization, which isn't your situation. With Anthropic's Terraform provider, the line in `anthropic_federation_rule` looks like this:

```hcl
workspace_id = anthropic_workspace.research.id
```

If a rule does cover all workspaces or more than one, the job's federation profile file names the workspace to use through its own `workspace_id` setting.